**Q: My understanding is that the object tree in the Zoom Video SDK for Web is four levels deep. Is that right?**

Yes. The Zoom plugin's guide "Singleton Hierarchy: Navigation Guide" (in anthropics/knowledge-work-plugins) describes it as 4 levels deep, numbered from zero. Level 0 is the global `ZoomVideo` module, which is the default export. Level 1 is `VideoClient`, the root singleton. Level 2 holds two kinds of object: the media `Stream`, which the guide labels the main interface, and the feature clients, such as the one returned by `getChatClient()`. Level 3 is the `Participant` object, which carries fields such as `userId` and `displayName`.